Pausing and a history of runs are both available for one of the resource types that teams can declare in repository files. The `ant apply` command, part of the `ant` CLI from version 1.30.0 onward, builds Claude API resources from such files: agents, environments, skills, memory stores, deployments, and vaults. Within that list, the feature that can be paused and whose past runs appear in a run history is scheduled deployments in Claude Managed Agents.